Some of the component makers that a business development director tracks build to order in small runs, while others turn out large volumes. He wants a chart that shows the difference to colleagues who have never visited a plant. A 2x2 matrix does this by crossing two axes to form four quadrants.

The Industrial line of the Frameworks Reference gives him two common axis pairs to work with. That file sits in the competitive-analysis skill of the Market Researcher plugin, part of Anthropic's anthropics/financial-services repository. The pairs are customization × scale, and geographic scope × vertical focus.

Customization × scale fits the contrast he started with: one axis shows how tailored a maker's output is, and the other shows how large its operation is. Should his colleagues ask instead about territories and the industries each maker concentrates on, geographic scope × vertical focus is the listed pair for that view.